An engineering lead named Tomás wants his three new hires to learn how to build on Claude, and he wants some way to check that the material stuck. His current workaround is a list of questions that he writes himself after each topic.

The Claude Academy course "Building with the Claude API" already has those checkpoints. It contains 8 quizzes in total, and the Final Assessment counts as one of them. The course also has a completion badge. The first checkpoint, labeled Quiz 1 of 8, is the "Quiz on accessing Claude with the API", and it is listed at 6 minutes. It sits after the Structured data lesson and before the Prompt evaluation lesson. Tomás can point his hires to academy.claude.com and have them take each quiz as they reach it.